**What prompt injection can do in Claude for Word**

*Is prompt injection in the Word add-in a theoretical worry, or has anything concrete been shown?*

It has shown up in testing. Prompt injection means hiding malicious instructions in document content so that Claude takes actions you did not intend. Testing identified scenarios where Claude for Word can be manipulated to:

* Extract and share sensitive information, through web searches containing your sensitive data or file system access that exposes proprietary information.
* Modify critical content such as contract terms or financial figures.
* Perform destructive actions without verification when allowed to act unsupervised.

For these reasons, use the add-in only with trusted documents and review its confirmation requests for risky operations carefully.